A numerical score and a written rationale for every rubric dimension were the results of an overnight scoring run covering 4,000 accounts in Anthropic's US mid-market book. The evidence came from three places: deep web research, Salesforce and BigQuery. Accounts were handled individually, one after another. Travis Bryant, Head of US Mid-Market GTM (go-to-market), set up the run, and the product that carried it out was Claude Cowork.